**Using the Claude API skill outside Claude Code**

*My agent environment supports Agent Skills but isn't Claude Code. I assumed `claude-api` was locked to Claude Code. Wrong?*

That assumption is mistaken. Claude Code ships with `claude-api` bundled, but the skill is open source and lives in the Anthropic skills repository at github.com/anthropics/skills. From there it can be installed in any environment that supports Agent Skills. Run this `npx` command:

```bash
npx skills add https://github.com/anthropics/skills --skill claude-api
```

The URL identifies the repository, and `--skill claude-api` names the skill to install, the one that gives Claude reference material for the Messages API and Claude Managed Agents (beta).